A backend developer sometimes doesn't have the state for an ad placement and wonders what a state-limited rule should say then: skip, pass or reject?

`evaluate_rule` in the Python engine of the Claude Cookbook guide "Content policy enforcement with Claude" answers this for one rule. `scope` is where the rule applies and `when` is the violation:

```python
def evaluate_rule(rule, fields, context=None):
    rr = RuleResult(rule["id"], rule.get("action", "flag"), "clear")
    if "scope" in rule:
        rr.scope_result = _eval(rule["scope"], {**fields, **(context or {})}, rr.scope_trace)
        if rr.scope_result is False:
            rr.outcome = "out_of_scope"
            return rr
    w = _eval(rule["when"], fields, rr.trace)
    if rr.scope_result is None:
        rr.outcome = "clear" if w is False else "unknown"
    else:
        rr.outcome = "fired" if w is True else "clear" if w is False else "unknown"
    return rr
```

A false scope gives `out_of_scope`. Otherwise `when` maps to `fired`, `clear` or `unknown`. With an unconfirmed scope, his case, only a definite pass is safe: `clear` if `when` is false, `unknown` otherwise.